**Picking repositories for a Claude Code cloud task**

*GitHub is connected, but where do I tell Claude which repo to work in? My change touches a frontend repo and a backend repo, so do I need two sessions?*

One session can cover both. You can add multiple repositories to a Claude Code cloud session, which runs on cloud infrastructure, and work across them together.

To choose, go to claude.ai/code or the Code tab in the Claude mobile app and click the repository selector below the input box. The layout at claude.ai/code can differ: if the input box sits in the middle of the window, open the folder menu, which is the first control under the box, and then its **Repositories** submenu.